Five numbered sections carry a deposition from start to finish: background first (I), then a good-fact topic (II), a bad-fact topic (III), impeachment material (IV) and finally the pivot fact sequence (V), aimed at the thing the case turns on. Three unnumbered parts follow, namely an exhibit list, marker discipline and notes for the attorney. This is the layout of the outline that the `/deposition-prep` skill writes, in the litigation-legal plugin of Anthropic's claude-for-legal repository.